**Q: We've always had to list GitHub's irreversible actions by exact tool name before Claude Desktop on 3P would run them unprompted. Does that hold when a task is in Auto mode?**

On newer versions it doesn't. The general rule is that some of a built-in server's irreversible actions need an `"allow"` under the tool's exact name in `toolPolicy`, the per-tool approval setting on a `managedMcpServers` entry.

In Claude Desktop 19.39161.1 or later, a task running in Auto mode doesn't need that entry for GitHub's irreversible actions. Auto mode's safety classifier decides on them, and the user sees no prompt. Both conditions matter: the version has to be 19.39161.1 or later, and the task has to be in Auto mode. To keep such a tool behind approval, set it to `"ask"`.